# Code review: which ID goes first in nested beta calls (Anthropic TypeScript SDK)

A pull request added these calls against the beta namespace of the Anthropic TypeScript SDK. Here `client` is the SDK client and `params` is each call's parameter object.

```ts
await client.beta.memoryStores.memories.create(memoryStoreID, { ...params });        // 1
await client.beta.memoryStores.memories.update(memoryStoreID, { ...params });        // 2
await client.beta.memoryStores.memoryVersions.retrieve(memoryID, { ...params });     // 3
await client.beta.memoryStores.memoryVersions.redact(memoryStoreID, { ...params });  // 4
await client.beta.skills.versions.retrieve(skillID, { ...params });                  // 5
```

**Line 1 is correct.** Creating a memory targets the store's collection, POST /v1/memory_stores/{memory_store_id}/memories, so `memoryStoreID` comes first and a `BetaManagedAgentsMemory` comes back. The `list` method takes the store ID too and returns a `BetaManagedAgentsMemoryListItemsPageCursor`.

**Line 2 passes the wrong ID.** For one memory, `retrieve`, `update` and `delete` take `memoryID` first. They send GET, POST and DELETE to /v1/memory_stores/{memory_store_id}/memories/{memory_id}.

**Line 3 confuses a memory with a memory version.** This `retrieve` expects `memoryVersionID` and calls GET /v1/memory_stores/{memory_store_id}/memory_versions/{memory_version_id}. Only `memoryVersions.list` takes `memoryStoreID` first.

**Line 4 needs the version ID as well.** The `redact` method posts to /v1/memory_stores/{memory_store_id}/memory_versions/{memory_version_id}/redact and returns a `BetaManagedAgentsMemoryVersion`, the same type that `retrieve` returns.

**Line 5 repeats the pattern for skill versions.** In `client.beta.skills.versions`, `create` and `list` take `skillID` and use /v1/skills/{skill_id}/versions, while `retrieve` and `delete` take `version` and use /v1/skills/{skill_id}/versions/{version}. The `retrieve` call returns a `BetaSkillVersion`.

Requested changes:

```ts
await client.beta.memoryStores.memories.update(memoryID, { ...params });
await client.beta.memoryStores.memoryVersions.retrieve(memoryVersionID, { ...params });
await client.beta.memoryStores.memoryVersions.redact(memoryVersionID, { ...params });
await client.beta.skills.versions.retrieve(version, { ...params });
```